A wedding planner owes a client a long message covering the venue, the caterer, and the schedule. The reply is already open on her Windows laptop, and she would rather talk it through than type several paragraphs.

Quick write, a beta feature of Claude Desktop announced on December 17, 2026, lets her dictate with Claude into other apps. Because it types the dictated text where the cursor is, she can dictate a long email right in the draft. With Dictate anywhere turned on under Quick write in Settings > Desktop app, she places her cursor in the body of the email, holds Right Ctrl, and says what she wants to write. On macOS the key would be Right Command. The text is typed into the draft at the cursor's position.